**The key's creator is leaving the company**

A publishing house runs a small chat command that lets the security desk sign an editor out of Claude on every device. The person who created the command's key has handed in notice, and the developer who maintains it plans to issue a replacement on her last day so that the command doesn't break.

Continuity doesn't require that swap. The command calls `POST /v1/organizations/users/{user_id}/sign_out`, a beta Admin API endpoint for Claude Enterprise organizations, with an Enterprise Admin API key that has the `write:members` scope. Such a key keeps working after its creator changes role or leaves the organization.

If the publisher prefers to stop the old key, it must delete it: first look in the **Keys** section of the API settings page in claude.ai, and if the key isn't listed there, use the API keys page of admin.claude.com.